**Q: How does the Claude API know which part of my prompt I want cached?**

You declare it with a "breakpoint." Prompt caching on the Claude API stores a static prefix for reuse across calls, and the breakpoint goes right after that prefix. You can pass `cache_control` at the top level of the request and let the API place one breakpoint after the last cacheable block, or you can put the marker on a specific block yourself. This argument to `client.messages.create` in the Python SDK puts it on the system prompt:

```python
system=[{"type": "text", "text": SYSTEM_PROMPT, "cache_control": {"type": "ephemeral"}}]
```

The content covered by the breakpoint has to stay unchanged between calls to be read from the cache, so volatile content belongs below it.